During an overnight eval of a contract-drafting helper, several attempts failed outright and a few answers were cut off. The developer worries that these were averaged in and dragged the score down.

In Claude's hillclimb eval report they are counted separately. A `Variant`, one tested version in the hillclimb/v2 `state.json`, has an optional `errors` field that tallies failed attempts from `errors.jsonl` together with rows marked `status:truncated`:

```ts
errors?: { total: number, by_class: { [cls]: number }, truncated: number },
```

The three parts are an overall `total`, a `by_class` map from error class to count, and a `truncated` count. The report displays these attempts as a "WARNING N not scored" badge and never includes them in the means. The average she sees therefore reflects only scored attempts, and the badge shows how many were left out.